**Q: In our old code we passed stop sequences so output ended cleanly at a delimiter and then parsed the fields. Is that option just hidden somewhere in the Swift Foundation Models package?**

It isn't hidden; it's absent. Claude for Foundation Models (beta, Swift) does not let you set stop sequences, because Apple's Foundation Models provider protocol has no representation for them. If the delimiter was there to help you pull out fields, the package's structured output may cover the need: mark a type `@Generable` and request it with `generating:`.

```swift
@Generable
struct Trip {
  @Guide(description: "Destination city") var destination: String
}
let response = try await session.respond(to: "Plan a trip to Tokyo.", generating: Trip.self)
```

This requires a model that supports structured output; otherwise the package throws `LanguageModelError.unsupportedGenerationGuide`.